# The Report Analysis Playbook in the TRES Finance Plugin

The TRES Finance plugin for Claude Code covers blockchain accounting workflows, ledger management and transaction analysis. One of its skills, `tres-report-analyzer`, analyzes XLSX exports of TRES reports. That skill carries a reference file, `references/analysis-playbook.md`, titled the Report Analysis Playbook. The file holds a detailed analysis checklist for each TRES Finance report type, and it instructs Claude to follow the checklist that matches the type it has identified.

## Report names and type codes

Each checklist is headed by a report name and a type code. These pairings include:

| Report | Type code |
|---|---|
| Ledger Reconciliation | `RECONCILIATION_LEDGER` |
| Asset Roll Forward | `ASSET_ROLL_FORWARD` |
| Cost Basis Roll Forward | `COST_BASIS_ROLL_FORWARD` |
| Realized Gains & Losses | `EXTENDED_RAW_TRANSACTIONS` |
| Asset Balances | `RAW_BALANCES` |
| Historical Balance Format | `HISTORICAL_BALANCE` |
| Asset Balances V2 | `RAW_BALANCES_V2` |
| Asset Balances - Archives | `ARCHIVED_BALANCES` |

## The most complex report

The playbook calls Ledger Reconciliation the most complex report, with 7 tabs and 57 columns. Its strategy is top-down: Claude begins at the Summary tab and drills down only where checks fail.

That Summary tab contains 12 attribute rows, and Claude is told to read all of them. The key row is **Check**. When the Running check and the Historical check both equal zero, the organization is fully reconciled. From this tab Claude reports three things: the total Running Fiat closing balance, the total Historical Fiat closing balance, and whether the check passes.